An IT manager at an architecture firm maintains a spreadsheet of every outside service and how long each keeps company data. Her firm lets Anthropic learn from its developers' coding sessions, and two cells in that row are empty: retention period, and whether the data is tied to other records about the firm.

Both answers come from the terms of the Development Partner Program, Anthropic's optional program through which eligible organizations share their Claude Code sessions. Shared data is stored securely for up to two years. Data used for model training will not be associated with other customer information.

A footnote belongs in the spreadsheet as well. Leaving the program doesn't change the first cell, because previously provided data is still stored for up to two years after an organization opts out.